Following a general setup guide, an engineer at a video post-production studio tries to run an agent's work on the studio's own render machines. The guide tells him to obtain an environment key and launch a ready-made worker, and he also hopes to link the agent to an internal tool server through a tunnel. The studio reaches Claude through Claude Models on Google Cloud (Anthropic managed), the Anthropic-operated Claude API tied to a Google Cloud project.

Managed Agents works on this platform, with two differences that affect his plan. Self-hosted workers must be written by the developer, because the usual environment-key steps and the pre-built workers don't apply. The `ant beta:worker` command of the `ant` CLI isn't supported here either. MCP tunnels aren't available, so the design can't depend on one. He schedules time to write the worker himself.